The raw JSON format of a Claude API tool definition is an object with `name`, `description` and `input_schema`, written out by the developer instead of being generated from code. It applies in three cases: the manual approach to tool use, SDKs that have no tool runner support, and PHP's `BetaRunnableTool`, which combines a run closure with a hand-written schema.

```json
{
  "name": "get_weather",
  "description": "Get current weather for a location",
  "input_schema": {
    "type": "object",
    "properties": {
      "location": {"type": "string", "description": "City and state, e.g., San Francisco, CA"}
    },
    "required": ["location"]
  }
}
```